# Troubleshooting: Microsoft Foundry calls from self-hosted Claude Managed Agents on Azure Kubernetes Service

Suppose a self-hosted Claude Managed Agents server on Azure Kubernetes Service is meant to reach Microsoft Foundry through Microsoft Entra ID, and agents can't get model responses. Work through these checks in order.

**Is the resource name only the first part of the hostname?** For a Foundry resource at `my-resource.services.ai.azure.com`, the settings file should read:

```yaml
inference:
  provider: foundry
  foundry:
    resource: my-resource
```

The credential doesn't belong in this block, because the server takes it from its environment.

**Can the pod get an Azure identity?** Azure variables don't pass through the server chart, so the install relies on workload identity. Three things must be in place: a service account with the workload identity annotation named in the chart's `values.yaml`, that account's name in `server.serviceAccountName`, and `server.azureWorkloadIdentity` set to `true`. The last setting is specific to Azure Kubernetes Service.

**Is a Foundry API key still set?** Entra ID authentication requires `ANTHROPIC_FOUNDRY_API_KEY` to be unset. The server then obtains a token for a workload identity, a managed identity, or a service principal. A service principal is configured with `AZURE_TENANT_ID`, `AZURE_CLIENT_ID`, and `AZURE_CLIENT_SECRET`.

**Does the identity have a role?** Whichever identity is used needs an Azure role on the Foundry resource that permits calls to its model deployments.

**Does the deployment name match the model ID?** Every Foundry request names a deployment, and the server fills that in with the model ID. If your deployment of `claude-opus-5-6` is called `team-a-opus`, add a mapping under `inference:`:

```yaml
  model_id_overrides:
    claude-opus-5-6: team-a-opus
```